**I have twelve API routes I'd like one Claude Tag credential restricted to. Can I list each of them as a path prefix?**

Twelve is too many: `path_prefixes` accepts at most 8 entries, each up to 128 bytes. In the Claude Tag API (beta, Claude Enterprise organizations only), a Bundle credential also needs 1–100 entries in `allowed_hosts`, and its `display_name` can be up to 255 characters. Going outside any of these returns `400` with no error code.

Prefixes match by leading text, so routes that share a parent can collapse into one entry. For example, `/v1/data/` covers every path under `/v1/data/`, though not `/v1/data` itself. Limit the secret at the service too, since prefixes don't replace its permissions.